An artifact in claude.ai or the Claude Desktop app that shows up in a fallback typeface may have been unable to fetch its font from Google Fonts. Loading such a typeface sends requests to two optional third-party hosts, and blocking them leads to substitute typefaces. Those hosts are `fonts.googleapis.com` and `fonts.gstatic.com`. Any block on them should be a fast rejection, since a silent drop holds up the page's first render.